**What the current Claude models do well, and how prompting shapes their output**

The latest Claude lineup consists of Claude Fable 5.2, Claude Opus 5.6, Claude Sonnet 5.6 and Claude Haiku 5.5. These current models excel in six areas: reasoning, coding, multilingual tasks, long-context handling, honesty, and image processing. Long-context handling means working with large inputs, and each of the four models has a context window of 1M tokens. All four also accept images as input alongside text, and they produce text as output.

Beyond those strengths, the current models have a recognizable style. Their responses are engaging, a quality that fits products built around rich, human-like interactions. Some developers want that fullness, and others want brevity. For the second group, the tool is prompt engineering: the practice of writing the prompt so that it steers the model toward the output you need. Response length is one of the things it can steer, so a developer who finds the answers from Claude Opus 5.6 longer than the application calls for can say in the prompt how long they should be.

Anthropic collects its advice on writing prompts in a guide titled Prompting best practices. The guide works at two levels. It gives general guidance on prompting Claude, and it also gives model-specific guidance. A team that is tuning prompts for one particular model therefore uses the same guide as a team that is learning the basics.